**Test plan: assertions to revise in a Claude Enterprise Analytics ingestion job**

Our job validates responses from the Claude Enterprise Analytics API before loading them. The session rule announced on November 20, 2026 for chats in Chat and Cowork unified made a session run from Claude's first successful Bash command, file creation, or file edit on a UTC day to the end of that day. Several assertions assumed the old behavior. Below, `chat` and `sessions` are the objects inside `chat_cowork_unified_metrics` in the List User Activity endpoint.

| Old assertion | Why it broke | Action |
|---|---|---|
| `message_count` stays steady in each object | Messages counted in `chat` before the session started and in `sessions` afterward, so either value could go up or down | Remove |
| Connector totals summed across both objects are unchanged | In most chats `connectors_used_count` and `distinct_connectors_used_count` split like messages, and each sum could be higher or lower | Downgrade to a warning |
| A chat appears in `chat.distinct_conversation_count` only on days with `chat` messages | A chat counted on every day it received a message, even one counted in `sessions`, so the value could be higher | Remove |
| `sessions.distinct_session_count` only grows | It could be higher, or lower for some users | Remove |
| Artifact counts stay in one object | They could move between `chat` and `sessions` | Remove |
| No session means no skill or plugin use in `sessions` | That use counted in `sessions` even on a day with no session | Remove |
| `action_count` and `file_edit_count` are stable | They counted in `sessions` during the session and could move either way | Widen tolerance |

One fixture also needs adding for Get Plugin Usage: a `plugin_name` of `third-party`. For chats that the change had reached, the API did not get the names of some plugins that Anthropic did not make, including our own, and these could appear under that value.